A data analyst has just installed a plugin for custom warnings and asks for the list of rules in a fresh project, where nothing has been set up yet.

The `/hookify:list` command of the hookify plugin, in Anthropic's claude-plugins-official repository, covers this case. When no rules exist, Claude is told to show the heading "No Hookify Rules Configured", say "You haven't created any hookify rules yet." and offer three ways to start. The analyst can use `/hookify` to analyze the conversation and create rules, manually create a file such as `.claude/hookify.my-rule.local.md`, or see `/hookify:help` for documentation. The message also includes an example:

```
/hookify Warn me when I use console.log
```

That form passes an explicit instruction to `/hookify`, which creates a rule from it.